`agent`, a required field when a Claude Managed Agents session is created, is either a string or an object, in one of three forms:

- A plain ID such as `"agent_abc123"` resolves to the agent's latest version.
- `{type: "agent", id, version}` pins the session to the stated version.
- `{type: "agent_with_overrides", id, version?, ...}` changes `model`, `system`, `tools`, `mcp_servers` or `skills` for this session alone, with `version` optional.

All three point at an agent that was created beforehand.